Priya works almost entirely in a terminal. Her team runs a remote tool server, and she wants it attached to her claude.ai account as a connector without leaving the shell to set it up. She asks a colleague whether the command line can do this.

It can, as of Claude Code 2.1.335. That release added a `--web` option to the command for adding MCP servers:

```bash
claude mcp add --web
```

An MCP server is a server that supplies tools Claude can call. With `--web`, the command takes a remote MCP server and adds it as a claude.ai connector, directly from the terminal. One condition applies: the feature is available on paid plans. Priya is on a paid plan, so she can register the team's server from the same window where she writes code.